A volunteer maintainer of an open-source library needs a sandboxed release script to use GitHub, and he is unsure which host names to permit. The README of Anthropic Sandbox Runtime (srt), a tool that restricts a process's network and filesystem access at the OS level, offers a recipe that it says covers all necessary endpoints. It puts four entries in `network.allowedDomains`: `github.com`, `*.github.com`, `lfs.github.com` and `api.github.com`. It also sets `filesystem.allowWrite` to `["."]`, making the current directory writable. He places this in `~/.srt-settings.json`:

```json
{
  "network": {
    "allowedDomains": [
      "github.com",
      "*.github.com",
      "lfs.github.com",
      "api.github.com"
    ],
    "deniedDomains": []
  },
  "filesystem": {
    "denyRead": [],
    "allowWrite": ["."],
    "denyWrite": []
  }
}
```

Hosts missing from the list are blocked by srt's network allowlist.